The CSV path of the catalog refresh, in the seo-ai-visibility skill of Anthropic's small-business plugin, applies to stores without Shopify or Wix. Claude is told to say the steps plainly to the owner, and the suggested wording is: "Export your products to CSV, send me the file, and I'll send back a version with the titles, descriptions, alt text, and SEO fields rewritten. You import it and check the first few before letting it run."